`aud_tenant` is the authorization server tenant in self-hosted Claude Managed Agents, and it is set on a `wag` vault credential. If you set one there, it becomes part of the workload authorization grant, as does any scope on that credential. The grant's other contents are the agent's ID, a tenant ID and a workspace ID. Both the tenant ID and the workspace ID are always `default` under the grant setup that Anthropic documents. The grant's subject is the agent, not a user.